Where a company is headquartered, when it was founded, its key stats and a summary of its business go in the upper-left part of a strip profile's first slide, under the header Company Overview. Next to it on the right, revenue drivers, products and services, competitive position and growth drivers appear under Business & Positioning. This arrangement of the top two quadrants is specified for company profile slides by fsi-strip-profile, a skill in the investment-banking plugin of Anthropic's anthropics/financial-services GitHub repository.